A retailer, travel company, telecom provider, or entertainment business that wants AI agents inside its own app, wired to the systems it already runs, is the audience for one of Anthropic's industry offerings. Anthropic's claim on claude.com is that such a company can build and deploy both customer-facing consumer agents and internal merchant agents in weeks with Claude's help. That offering is called Claude for commerce.